Swapping the secret inside a Claude Code agent proxy credential changes its identifier while leaving its name, profile and allowed hosts as they were. References to the old credential, including those from agent proxy destinations and rules, move to the new one. Anyone tracking a credential by ID in the Compliance API feed will therefore see a different identifier after the swap. This operation is called a rotation, and `GET /v1/compliance/activities` reports it as `ccr_agent_proxy_credential_rotated`.